**Troubleshooting `footerLinksRegexes` badges in Claude Code**

The `footerLinksRegexes` setting (user or managed settings) makes Claude Code render clickable badges below the input box when an entry's `pattern` regex matches turn output. Each entry builds its link from a `url` template and can carry a `label`.

**The pattern matches, but no badge appears.** Check the length of the finished URL first, since Claude Code drops any constructed URL over 2048 characters. Then check the scheme. Besides `https` and `http`, only these editor and workspace deep-link schemes are allowed: `vscode`, `vscode-insiders`, `cursor`, `windsurf`, `zed`, `jetbrains`, `idea`, `slack`, `linear`, `notion`, `figma`.

**The badge text is cut off.** Labels are truncated to 28 display columns. When an entry has no `label`, the badge shows the matched text, so a pattern that matches a long string produces a clipped badge. Add a `label` that uses a short named capture, such as `"{key}"`.

**The interface hangs right after Claude finishes a turn.** At that moment Claude Code matches every entry's `pattern` against the turn output on the main thread, and a slow regex holds up the UI until it returns. Look for nested quantifiers. A pattern like `(a+)+$` can need exponential time on certain inputs and freeze the session. Rewrite it to be linear and don't nest `+` or `*`.

**You suspect that your custom status line is hiding the badges.** The two render together. A status line is for a script-driven row that computes its content from session data, and badges are for turning IDs from the conversation into links without a script.